**After running `map_query_to_reference`, the embedding always lands in `obsm["X_scVI"]`, correct?**

Only for scVI models. The `map_query_to_reference` function, from the scArches guide in the scvi-tools skill of Anthropic's bio-research plugin, picks the key from the model type. With `model_type="scanvi"`, which is the default, the latent representation (the embedding of your cells) is stored in `obsm["X_scANVI"]`; with "scvi" it goes to `obsm["X_scVI"]`.

```python
rep_key = "X_scANVI" if model_type == "scanvi" else "X_scVI"
adata_query.obsm[rep_key] = query_model.get_latent_representation()

sc.pp.neighbors(adata_query, use_rep=rep_key)
sc.tl.umap(adata_query)
```

Whichever key is chosen, the function computes neighbors on that representation with Scanpy and then a UMAP before returning the mapped data.